**Where a Slack-issued ID goes in the Claude Tag API**

A developer holding a channel or workspace ID issued by Slack can meet it in two places in the beta Claude Tag API, available to Claude Enterprise organizations. Inside a body or response it is always nested under `slack`, at `slack.channel_id` or `slack.workspace_id`. In the query string it is the value of `slack_channel_id` or `slack_workspace_id`. Those last two names switch meaning when used as fields in a request body or response, where they carry the `id` that the Claude Tag API issues.